Continuing an agent that Claude Code spawned earlier no longer goes through the Agent tool: as of version 2.1.77, that tool does not accept `resume`. Messaging a stopped agent also no longer produces an error, because the agent is resumed automatically in the background. Both cases are now handled by one call, written `SendMessage({to: agentId})`.